**Social rows and email rows compared: the canva-creator skill**

In Anthropic's small-business plugin, the canva-creator skill builds a campaign calendar in which each row has a `Path`: either `Canva (social)` or text-only email. The two paths are handled differently almost throughout.

| | Social row | Email row |
|---|---|---|
| Canva | Designs are generated | No Canva calls at all |
| Copy | Caption | Subject, preheader and body |
| Call to action (CTA) | Follows the hook and one product benefit, before 3-5 hashtags | Exactly one, for the most important action |
| Stage 5 | Staged in HubSpot | Not staged; shown inline, grouped by send date |

To keep the paths apart, the skill re-checks the `Path` column before every API call. That rule sits among its approval gates, next to two others: the owner approves the total design count at pre-flight, before Stage 1, and Checkpoint 1, the calendar approval, is never skipped, because generating earlier is the skill's largest source of wasted work.

Captions are sized per channel: X up to 280 characters, Facebook up to a recommended 500, Instagram up to 2,200. They open with the value instead of lines like "We're thrilled to announce" or "Exciting news!" and 30 hashtags is the excess to avoid.

Voice is the shared element. Emails use the same tone markers from the brief as the captions, since owners want emails to sound like them and not like a templated newsletter. Emails also contain no image references such as "see image above." Owners copy the approved text into HubSpot Marketing Email, Mailchimp, Gmail or M365 and add any visuals there.